**Which MCP definition still accepts `enumNames`?**

Existing Model Context Protocol (MCP) enum schemas that label values with the non-standard `enumNames` array look like this:

```json
{
  "type": "string",
  "enum": ["#FF0000", "#00FF00", "#0000FF"],
  "enumNames": ["Red", "Green", "Blue"]
}
```

Here `type` (always `"string"`) and `enum` (strings) are mandatory, whereas `enumNames`, `title` and `description` can be omitted. The definition that allows this is the only one of the five in the meta-schema proposed by SEP-1330 (created 2025-08-11) without `additionalProperties: false`, and its name is `LegacyEnumSchema`. Check the current specification for changes made after the SEP was finalized.